**Memo to service owners: running the Anthropic Java SDK in our applications**

Several teams now call the Claude API from Java. Four SDK behaviors affect how those services are operated.

*Tracing.* The SDK works with OpenTelemetry. Once an application registers an OpenTelemetry tracer provider, the SDK emits one span per request that it sends. Registering the provider is the application's job, so confirm that your service does it if you expect Claude API calls in your traces.

*API version.* Every Claude API request is made against an API version. The Java SDK uses whichever version was current at the release of its major version, and `2026-10-21` first arrived with SDK 3.0.0. Record each service's SDK major version, because upgrading to a new major version is the step that moves the service to a new API version.

*Error handling.* The SDK has no checked exceptions, so the compiler will not point you to places where a call can fail. The reasons for that choice: checked exceptions are verbose, they invite handling at a layer that can do nothing about the error, and the function coloring problem makes them tedious to propagate and a poor fit for lambdas. Choose a layer that can act on a failure and handle it there.

*Beta features.* These are offered ahead of general release for testing and early feedback. Most are called through `client.beta()`, and a given feature is switched on by passing its beta header to `.addBeta()` while building the message parameters. Searching a codebase for `.addBeta(` helps list the betas that a service enables.